**`completionExecutor` replaces a default of up to 64 threads**

`completionExecutor` is a client builder method, available in the latest version of the Anthropic Java SDK, that supplies your own executor for starting async requests, processing responses and running chained callbacks. Without it, the client uses a default executor with up to 64 threads. Callbacks that block, such as database queries, can occupy all 64. Work then runs on the thread that submits it, which can block the thread that made the call or a thread of the HTTP client.